Code with Claude: Extended San Francisco, Anthropic's event dated May 7, 2026, scheduled demos and office hours to run all day. The two had different access rules. Attendees could drop by for a demo between sessions, while office hours required signing up in advance.